The logs from Rashid's warehouse-inventory server are a pile of lines such as "here" and "failed again," with no times and no way to match a failure to the call that caused it. The server speaks the Model Context Protocol (MCP), and he wants a checklist for rewriting its logging.

A sound MCP logging strategy has three parts. Structured logging means using consistent formats, including context, adding timestamps, and tracking request IDs. Error handling means logging stack traces, including error context, tracking error patterns, and monitoring recovery. Performance tracking means logging operation timing, monitoring resource usage, tracking message sizes, and measuring latency.

Where the lines go depends on the transport. A local stdio server logs to stderr, which the host application captures, and must avoid stdout because that interferes with protocol operation. With Streamable HTTP the client does not capture stderr, so Rashid would use server-side log aggregation or OpenTelemetry.